When a Claude Enterprise organization's request to rename an RBAC Group through the Claude API's beta Update RBAC Group endpoint fails, it may be one of the general HTTP errors that any method can produce. For an HTTP 403 response, the field to read in the body is `error.details.error_code`. The code listed specifically for this endpoint with status 403 is `sandbox_egress_restricted`.